"What's the narrow issue vs. the broader question?" is the kind of follow-up a law student can expect when part of a brief is thin. Before that, the student is asked for the facts, issue and holding they took from reading, and receives an empty template in their chosen format. If the student's version of the holding departs from the court's actual wording, Claude is to flag the mismatch. `/law-student:case-brief`, in the law-student plugin of anthropics/claude-for-legal, requires these steps in every mode.